The owner of a small bakery in Leeds handles her own leases and supplier agreements and has no solicitor to ring. While setting up the `legal-builder-hub` plugin from anthropics/claude-for-legal, she picks the third role in the `cold-start-interview` skill: non-lawyer without regular attorney access. For that answer, the skill tells Claude to add guidance on finding an authorised legal professional.

It names the professional regulator's referral service as the fastest starting point: the SRA/Bar Standards Board in England & Wales, the state bar in the US, the Law Society in Scotland, NI, Ireland, Canada and Australia, or the local equivalent. The skill says many offer free or low-cost initial consultations. For small businesses it also points to local law school clinics and SCORE mentors, and for individuals to legal aid organizations, which cover many practice areas.